Editor autocomplete offered two short options after `programs.`, and a developer on a film-location scouting app picked the first one for the customer approval widget.

The first was `programs.edc`, which is the wrong field. On Claude Platform, `programs.edc` on a user profile reports Enterprise Data Controls, and a platform can't offer Enterprise Data Controls to its customers. The field doesn't apply to a platform that offers Enterprise Frontier Safeguards (EFS).

The widget needs `programs.efs` (`Programs.Efs` in C# and Go). It is returned when the customer's user profile is retrieved with `GET /v1/user_profiles/{id}`. Its `status` is `pending`, `active`, or `rejected`, and its `features` field says what the approval covers. Changing `edc` to `efs` points the widget at the customer's EFS status.